**React Native and the Anthropic SDK for TypeScript**

The Anthropic SDK for TypeScript does not support React Native at this time. The SDK, installed from npm as `@anthropic-ai/sdk`, is built for server-side TypeScript or JavaScript applications, and its supported runtimes include Node.js, Deno, Bun, Nitro, Cloudflare Workers and the Vercel Edge Runtime. React Native is named explicitly as an environment outside that support.